A logistics startup's developer logs every agent event to a text file and scrolls through it whenever a route-planning run goes wrong. He would like a link in his logs that leads to a view of that run.

Each session in Claude Managed Agents (beta) has a trace at `https://platform.claude.com/workspaces/default/agents/sessions/{session_id}`. With the PHP SDK he can print the URL as soon as `$client->beta->sessions->create()` has returned `$session`:

```php
echo "Trace: https://platform.claude.com/workspaces/default/agents/sessions/{$session->id}\n";
```

The `default` segment is correct only when the API key belongs to the Default workspace. His staging key lives in a different workspace, so for staging he replaces `default` with that workspace's ID:

```php
echo "Trace: https://platform.claude.com/workspaces/{$workspaceId}/agents/sessions/{$session->id}\n";
```

Here `$workspaceId` is a value from his own configuration. The final path segment is the session ID in both forms.